**Sample prompts for MLflow Skills?**

The marketplace listing for MLflow Skills, a Claude Code plugin for tracing, evaluating and improving AI agents with MLflow, suggests several. To get going, try "set up MLflow for my project". For adding tracing, there is "instrument my agent with MLflow tracing". Evaluation can be requested with "evaluate my agent's response quality". When a run has gone wrong, "analyze this trace — why did it fail?" asks for a diagnosis, and "fix this agent issue" asks for a repair. These are ordinary natural-language requests, and the plugin routes each one to the appropriate skill.